Research Only Mode is option 1 of the clinical-trial-protocol-skill in the anthropics/life-sciences repository. It runs only Steps 0-1, which collect device or drug information and research similar protocols. After Step 1 completes, the skill tells Claude to read the waypoint files, where progress is stored, and to generate a formatted markdown research summary saved to `waypoints/research_summary.md`. Claude is then to show a completion message with key findings and offer to continue with the full protocol or exit.